Two items go on the plan before a company points a workspace at its own bucket: people who will review Safety Cases, and a bucket dedicated to a single Anthropic organization. The reviewers are needed because Anthropic Human Review must be off for this arrangement to work. The arrangement is called customer-owned storage, part of Enterprise Frontier Safeguards (in beta) on Claude Platform on AWS.